A build engineer works interactively in Claude Code during the day and has a nightly script carry the same conversation forward. He assumed the script would inherit the permission mode he had left the session in, and it didn't.

Non-interactive resumes, `claude -p --resume` and `claude -p --continue`, don't take over the stored mode when they load a conversation from its transcript. Claude Code starts the run in the permission mode a new `claude -p` run would start in, whichever mode the session ended in. He should therefore expect the script to behave like any fresh `-p` run.

Plan mode is the single exception. A session that ended in plan mode can resume in plan mode under `-p`, on Claude Code v2.1.246 or later, but only under specific conditions, one of which is passing `--permission-prompt-tool`.